Aisha, a technical writer, reads long Claude Code conversations in fullscreen mode and wants Page Up and Page Down to move a whole screen instead of half. She doesn't know how to name keys that have no letter.

Claude Code's keybindings file, `~/.claude/keybindings.json`, has fixed names for these special keys: `escape` or `esc`, `enter` or `return`, `tab`, `space`, the arrows `up`, `down`, `left` and `right`, `pageup` and `pagedown`, `home` and `end`, `backspace` and `delete`, plus `wheelup` and `wheeldown` for mouse wheel scroll events.

Scrolling actions live in the `Scroll` context, available when fullscreen rendering is enabled. Aisha points the two paging keys at the full-viewport actions, which are unbound by default:

```json
{
  "bindings": [
    {
      "context": "Scroll",
      "bindings": {
        "pageup": "scroll:fullPageUp",
        "pagedown": "scroll:fullPageDown"
      }
    }
  ]
}
```